Mei teaches data journalism and is preparing a class tool in which the model should look things up online and run small scripts. She wants to confirm that her chosen model can do both before the term starts.

The `BetaServerToolsCapability` object in the Claude platform's beta Models API reports web search and code execution tool support. It has a `web_search` entry, a `code_execution` entry and an overall `supported` boolean. For example, with illustrative values:

```json
{
  "code_execution": { "supported": true },
  "supported": true,
  "web_search": { "supported": true }
}
```

One caveat matters for her planning. Each tool's entry is true when the model supports at least one version of that tool, not necessarily every version. A true value for `web_search` therefore does not prove that the particular version Mei intends to use is supported.